**Q: I'm sending Claude satellite images with "provide a fire risk score." How should I improve that prompt?**

Replace it with numbered steps, which yields much more accurate and useful assessments through the Claude API:

1. Residence identification: find the primary residence.
2. Tree overhang analysis: estimate how much roof is covered.
3. Fire risk assessment: evaluate overhanging trees for wildfire vulnerability.
4. Defensible space identification: check for continuous canopy and fuel ladders (vegetation carrying fire from ground to tree to roof).
5. Fire risk rating from 1-4.

Define each rating: 1 (Low Risk) has no overhang, 2 (Moderate Risk) under 25% of the roof, 3 (High Risk) 25-50%, and 4 (Severe Risk) over 50%. Then fix the output:

```
For each item above (1-5), write one sentence summarizing your findings, with your final response being the numerical rating.
```